A cloud engineer at an insurance company uses Claude Platform on AWS. She copied a command that lists Workspaces from a colleague who calls `api.anthropic.com` with a bearer token, but her team works with AWS credentials.

On Claude Platform on AWS, List Workspaces (part of the beta organization API) goes to a regional AWS host and is signed with SigV4, the AWS request-signing scheme, which curl handles through `--aws-sigv4`:

```bash
curl https://aws-external-anthropic.$AWS_REGION.api.aws/v1/organizations/workspaces \
    -H 'anthropic-version: 2026-10-21' \
    --aws-sigv4 "aws:amz:$AWS_REGION:aws-external-anthropic" \
    --user "$AWS_ACCESS_KEY_ID:$AWS_SECRET_ACCESS_KEY" \
    -H "x-amz-security-token: $AWS_SESSION_TOKEN" \
    -H "anthropic-workspace-id: $ANTHROPIC_AWS_WORKSPACE_ID"
```

The region appears twice, in the host name and in the signing string. The access key ID and secret go in `--user`, the session token goes in `x-amz-security-token`, and the `anthropic-workspace-id` header carries the value of `ANTHROPIC_AWS_WORKSPACE_ID`. The path, `/v1/organizations/workspaces`, matches the Claude API's.